Reading a draft pitch on the train, a managing director spots a small raised ² beside a revenue figure. He looks at the bottom of the slide for an explanation and finds only one note. He asks how his team can keep such orphan markers out of client decks.

The pitch-deck skill in Anthropic's anthropics/financial-services repository, which fills investment banking PowerPoint templates with data, has a rule for this. It states: "All superscript numbers (¹, ², ³) in slide body MUST have corresponding Notes entries." The Notes line is the second line of the slide's footnote, written as `Notes: (1) [First note]; (2) [Second note].` A ² in the body therefore needs an entry (2). The skill also requires all source citations to be included in footnotes, on the `Sources:` line. Both points reappear in the checklist that the skill has Claude verify before delivering the populated template.